While filling in a dependency spreadsheet, release manager Soledad hits a contradiction. One developer told her that the beta tool his Java prototype for Claude depends on needs SDK version 2.23.0, and another insists that it needs 2.24.0. She has to record one number before approving the upgrade.

The tool in question is the advisor tool, and both developers have grounds for their answer. The Anthropic Java SDK shipped versions 2.23.0 and 2.24.0 on the same day, 2026-04-09, and each listed the addition of the beta advisor tool.

The earliest version to list it is 2.23.0. Choosing 2.24.0 satisfies both developers and also brings in the Vertex EU region, which that release added. Soledad should note in her spreadsheet that the advisor tool was added as a beta feature.